**Q: Most of our MCP working group works at one company. Can we hold a quick private group meeting tomorrow? Also, are we required to meet weekly?**

A private meeting is not allowed, and tomorrow is too soon unless it was already published. Every Model Context Protocol (MCP) working group or interest group meeting must be open to all community participants, with no closed or organization-internal meetings. It must also be published on meet.modelcontextprotocol.io at least 7 days in advance.

As for weekly meetings, there is no fixed cadence. Leads set each group's meeting frequency, format and duration, so your group can choose its own rhythm as long as each meeting is open and listed with that 7-day notice.